**Agent-written scripts and the `running` status**

Scripts are how an agent makes its tool calls when async tools are enabled in a Claude Managed Agents (beta) session: it writes short ones so that it can continue working while calls are open. Those scripts can stay open after a model refusal or an error has stopped the agent, and they can keep the session in the `running` status. A client therefore has to handle the case in which the agent has stopped although the session still reports `running`.